**I've been tinkering with a local checkout of the Anthropic SDK for C#, and I'd love to try my changes inside one of my own apps. How do I make my app use that copy?**

Add your checkout to the app as a directory reference. The CONTRIBUTING.md file of anthropics/anthropic-sdk-csharp gives this command for using a local version of the library from source in another project:

```sh
$ dotnet add reference /path/to/sdk/src/Anthropic
```

In that command, `/path/to/sdk` is a placeholder: replace it with the location of the repository on your machine, and keep the `src/Anthropic` part at the end. It differs from the ordinary installation command, `dotnet add package Anthropic`, which adds the published NuGet package.